**The `ce-claude-code-managed-settings-2026-10-06` beta header**

`ce-claude-code-managed-settings-2026-10-06` is the `anthropic-beta` value that every request to `POST /v1/organizations/claude_code/managed_settings/rbac_group_default` has to include. That Claude API endpoint updates the default Claude Code managed settings and is part of a beta for Claude Enterprise organizations only. Leaving the header out produces a `404`, and so does calling from an organization that is not enabled for this beta.

```
anthropic-beta: ce-claude-code-managed-settings-2026-10-06
```